**The Conviso MCP Server: An Overview**

The Conviso MCP Server is a plugin listed in the Claude marketplace. It exposes the Conviso Platform to MCP clients, meaning applications that connect to tools through the Model Context Protocol (MCP). Access runs in both directions: a client can read Conviso Platform data and can also write it.

The read side spans eleven kinds of data. According to the marketplace listing, the server provides read tools for companies, projects, issues, assets, tickets, requirements and applications. It also provides read tools for scan histories, for SBOM (software bill of materials) and supply-chain components, for AI-pentest artifacts and executions, and for threat-model artifacts.

Writing is organized differently. The server's write tools come in two forms. The first is a generic mutation engine, where a mutation is an operation that changes data. This engine is allowlisted, so it is limited to a permitted set, and it has three operations: list, describe and execute. The second form is a group of curated shortcuts for the most common writes.

Reads on the Conviso MCP Server are therefore described by the type of data they cover, while writes are described by mechanism: one general engine with its list, describe and execute operations, and shortcuts beside it for the changes made most often.